`.env` is the file where a Docker Compose deployment of the Claude Enterprise MCP tunnel stack is switched to a private registry. Two variables go there, `PROXY_IMAGE` and `TUNNEL_CLIENT_IMAGE`, and you point them at your copies of the images. Make those copies first, by verifying the release at the public addresses and copying it by digest.

```
PROXY_IMAGE=<your copy of the proxy image>
TUNNEL_CLIENT_IMAGE=<your copy of the tunnel client image>
```